# File and Command Reference: MCP Server (TypeScript) × Claude Managed Agents

This quickstart lives in `managed-agents/mcp-server-typescript` within the anthropics/claude-quickstarts GitHub repository. It is an MCP (Model Context Protocol) server whose tools are Managed Agents session primitives, and its README lists Bun and the `ant` CLI 2.0 or later among its requirements.

## Where tool code goes

A new tool touches two files, in a fixed order.

- **`src/managed-agents.ts`** holds the SDK call, which is written first.
- **`src/tools.ts`** is where the tool is then registered. Each registration supplies a zod schema and one of the scopes `"agent"`, `"session"` or `"listing"`.

## Supporting files

- **`skill.md`** contains the setup walkthrough, along with a table of what the server deliberately does not expose: destructive operations and secrets.
- **`environment.yaml`** is the file from which the project's one required environment is created.

## Commands

The project has three commands, all run through Bun:

```
bun run stdio
bun run http
bun run typecheck
```

The first starts the server for Claude Desktop and Claude Code. The second starts it for claude.ai. The third type-checks the code. The two run commands correspond to the two entrypoints, `src/server.ts` for stdio and `src/server-http.ts` for Streamable HTTP. Because both entrypoints share one tool set, a tool registered in `src/tools.ts` belongs to the set that each of them serves.